**How are Asana AI Teammates governed? Our CIO is already unhappy about bots everywhere.**

That worry is known as agent sprawl: too many bots, no visibility and unpredictable costs. Arnab Bose, Asana's Chief Product Officer, told Anthropic it came up in nearly every early enterprise conversation, and he listed three principles behind Asana's approach. The first splits control: admins decide whether users can access AI Teammates, and users decide which ones are active, what they access and what actions they take. The second is auditability, since every action is recorded in task history where it can be seen. The third is that customer data is never used to train models, which Bose said means no new governance policies are needed to use AI Teammates.